`slack_channels.list`, under `client.beta.organization.claude_tag` in the Python SDK, returns a Slack workspace's channels from the Claude Tag API (beta, Claude Enterprise organizations only). Its `slack_workspace_id` argument takes Slack's own workspace ID, and iterating over the result fetches more pages as needed.

```python
import anthropic

client = anthropic.Anthropic()

channels = client.beta.organization.claude_tag.slack_channels.list(
    slack_workspace_id="T01ABCD2EFG"
)

for channel in channels:
    print(f"{channel.id}: {channel.slack.channel_id}")
```

With `slack_channel_id` added, the request looks up a single channel. It then ignores the cursor and any valid limit, and the response has no cursor.